**Bringing both the conversation and the branch from a Claude Code cloud session**

Continuing cloud work locally involves two things: the conversation and the git branch that the Claude Code cloud session produced. The conversation loads into your terminal after Claude checks that you are in the right repository. For the branch, first make sure your git state is clean, your checkout is of the session's repository, the branch has been pushed to the remote, and you are signed in to the session's claude.ai account. With those conditions met, the command to run is `claude --teleport`.